**A neutral Claude Approvals check**

The Claude Approvals check on a GitHub pull request can end neutral, and GitHub counts a neutral result as passing. That opens two routes to a merge without human review, even after the check is required and the policy file is enforced. The first is files that no rule in the policy covers. The second is an open pull request that still carries the neutral check it received while the policy was in observe mode. Rerun the check on such a pull request before it merges or enters a merge queue.